Tabletop role-playing sessions often last four hours, and the developer of a game-master companion for iPad worries that Claude will stop answering halfway through a dungeon. He has started sketching a timer to renew the device's credential.

His app authenticates with App Attest, where a verified iOS or macOS installation gets an access token for the Claude API. That token does expire after 1 hour, but the timer is unnecessary: the Claude for Foundation Models Swift package requests new tokens automatically as they expire.

The package also handles the first use on each device. It requests a challenge from Anthropic, attests the device with Apple's `DCAppAttestService`, and exchanges the verified attestation for an access token. He writes no attestation code. The package is in beta, requires the OS 27 betas, and might change its APIs during the beta.